**`previous_ip_range` on `org_ip_restriction_updated` (Claude Compliance API)**

`previous_ip_range` is an optional string-or-null field on the `org_ip_restriction_updated` activity, which the Claude Compliance API returns from GET `/v1/compliance/activities` when an organization's IP restriction is updated. It holds the IP range as it stood before the change. The field is absent unless the range itself was changed. Its counterpart, `ip_range`, gives the range as it is after the change, in a form such as "192.0.2.0/24".